# How to prepare a GKE cluster for self-hosted Claude Managed Agents

Self-hosted Claude Managed Agents, available on request through your Anthropic account team, gives each session its own sandbox pod, where the agent's shell and file tools run. On Google Kubernetes Engine (GKE), the controller for those pods comes from the Agent Sandbox add-on, and the steps depend on your cluster version and the release you install.

**Check the GKE version first.** The add-on requires 1.35.2-gke.1269000 at minimum. From that version up to, but not including, 1.36.3-gke.1767000, an install uses the add-on's `v1alpha1` API, and your sandboxes can break when GKE upgrades the cluster automatically.

**For a new install of the latest release:**

1. Move the cluster to 1.36.3-gke.1767000 or later if you are able to.
2. Enable the add-on:

   ```bash
   gcloud beta container clusters update <cluster> --enable-agent-sandbox
   ```

   When the add-on was enabled already, find out whether a migration is needed. This applies even to a cluster that has no sandboxes.
3. If you couldn't upgrade in step 1, put a hold on automatic upgrades. After installing, migrate your sandboxes while the hold is still in force.

**For release 0.16.0, don't follow step 1.** Keep the cluster on GKE 1.35 and hold automatic upgrades. GKE has no way to return a cluster to an earlier minor version, so a move past 1.35 can't be reversed.

**Pick a Helm version.** The stack installs from two Helm charts, one for the server and one for the sandboxes. On GKE 1.36.3-gke.1767000 or later, stay away from Helm 4.0.0 through 4.1.0. The install gives no sign of trouble, because the sandbox chart goes in under those versions, but it can reject a `helm upgrade` afterward.